Keep-tail compaction, the Claude API beta that summarizes older turns and retains recent ones verbatim, places one firm rule on the cut between the two parts when tools are in use. No tool call may be left open at the cut, and every tool call must sit on the same side as its result. The API rejects a compaction request whose final message is an `assistant` turn containing a tool call that has not yet received a result.